**Stopping `auto` or `bypassPermissions` mode from being used in Claude Code**

An administrator may want to rule out the Claude Code modes that skip prompts (`bypassPermissions`) or run without routine prompts (`auto`). Managed settings are the most useful place to do so, because values there can't be overridden. The value to write is the string `"disable"`. For `auto` mode it goes on `permissions.disableAutoMode`, and for `bypassPermissions` mode it goes on `permissions.disableBypassPermissionsMode`.